# One Skill File, Two Experiments

A skill or instruction file is guidance that a Claude-powered agent reads. When such a file is the thing being improved in a `/claude-api hillclimb` loop (repeated edits scored against a fixed eval), the way it reaches the model during the eval determines what the score means.

| Wiring in the eval | Question the score answers |
|---|---|
| File appended directly into the system prompt | Is the content good? |
| File loaded through the app's real skill-discovery path | Is the content good, and does the model find and use it? |

Neither wiring is wrong. Appending isolates the quality of the content. Going through discovery adds a second thing under test, namely whether the skill gets found and applied. The user chooses which measurement they want, and the eval runner must implement that choice. Suppose a developer asks whether an agent picks up a release-notes skill unprompted, while the runner pastes that skill into the system prompt. The results would say nothing about the developer's question.

Once the wiring is fixed, the diagnosis of failures has two freedoms unless the user objects.

The first concerns who reads. The model that studies transcripts and proposes changes can differ from the model under test, and a stronger model in that role is often worth it.

The second concerns what gets written. A proposed change need not be prose. If the transcripts show repeated mistakes in formatting a changelog entry, a worked example of a correct entry, a code snippet or a small helper script may guide the model better than one more paragraph of instructions. In that case, the concrete artifact is the thing to write.